# Case study: which credential did the slide generator use?

A small team was prototyping a tool that generates PowerPoint presentations through the Claude API. The tool relies on pre-built Agent Skills, which give Claude specialized expertise in areas such as document creation, data analysis and file processing.

## What happened

On Monday, Mei created an API key and set it in a terminal:

```bash
export ANTHROPIC_API_KEY="sk-ant-..."
```

Her script worked with no credential-handling code, since the SDK and `ant`, the Claude Platform CLI, read that variable on their own.

Later she switched to signing in with the CLI, the recommended method for local development, and ran `ant auth login` in the same terminal. She expected her script to use the new sign-in. It did so in a newly opened terminal, but not in the original one.

## Why the terminals differed

Two rules account for it:

1. After `ant auth login`, the SDK and the CLI use the signed-in credentials automatically, except when `ANTHROPIC_API_KEY` is set.
2. An `export` of the key applies only to the current shell session.

The original terminal still held the variable, so the exception applied. The new terminal had never received it, so the sign-in was used.

## What the team decided

On laptops, developers sign in with the CLI and leave `ANTHROPIC_API_KEY` unset. Anyone who prefers a key exports it for the session. The planned nightly job that builds decks in CI gets Workload Identity Federation instead, which is the method for code that runs in CI or on a server with an identity provider.